Each `web_fetch` call on a self-hosted Claude Managed Agents server adds one model request, and your inference provider bills you for it. A separate control governs how much of the page is read: `web_tools.max_content_tokens` limits the number of tokens from each fetched page that the model reads. That cap is a server-wide setting, so it covers every agent, and adding it also turns on web tools.